**Incident review: a read-only role that could see work but not poll for it**

*Background.* An operations team on Claude Platform on AWS ran a status tool for Claude Managed Agents under the `AnthropicReadOnlyAccess` managed policy, which grants `Get*`, `List*` and `CallWithBearerToken` in the `aws-external-anthropic` namespace.

*What had been working.* The tool read environment work through `GET /v1/environments/{id}/work`, `GET /v1/environments/{id}/work/{work_id}` and `GET /v1/environments/{id}/work/stats`. All three are authorized by `GetEnvironment`. It also followed sessions, reading `/events`, `/events/stream`, `/resources`, `/resources/{id}`, `/threads`, `/threads/{id}`, `/threads/{id}/events` and `/threads/{id}/stream` under `/v1/sessions/{id}`. `GetSession` covers every one of those reads, and CloudTrail records them as Data events.

*What broke.* An engineer reused the role for a self-hosted worker, and its calls to `GET /v1/environments/{id}/work/poll` were denied.

*Cause.* The engineer assumed that any `GET` under an environment falls to `GetEnvironment`. The poll route is the exception: it requires `ProcessEnvironmentWork`, a name that neither `Get*` nor `List*` matches. The worker's later calls would have failed too, because the same action guards these routes:

```text
POST /v1/environments/{id}/work/{work_id}
POST /v1/environments/{id}/work/{work_id}/ack
POST /v1/environments/{id}/work/{work_id}/heartbeat
POST /v1/environments/{id}/work/{work_id}/stop
```

Note that `/v1/environments/{id}/work/{work_id}` appears on both sides: `GET` needs `GetEnvironment` and `POST` needs `ProcessEnvironmentWork`.

*Resolution.* The worker received a separate role with `AnthropicSelfHostedEnvironmentAccess`, which grants `GetEnvironment`, `ProcessEnvironmentWork`, `GetSession`, `UpdateSession`, `GetSkill` and `CallWithBearerToken`. The status tool kept its read-only role unchanged.